**Q: We've run Terraform for years, so I guessed that an agent that accepts no tool results as URL sources would show up as `only` with an empty `tools` list in `anthropic_beta_agent`. Is that how it works?**

No. An empty `only.tools` list is rejected, and "none" is what allows no tool's results. In the `anthropic_beta_agent` data source of the Anthropic Terraform provider (public beta), the web_fetch `url_sources` setting describes where a Managed Agents agent's fetchable URLs may come from. Both `client_tool_results` (custom tools) and `server_tool_results` (web_search and web_fetch) have an `only` attribute, whose `tools` list names the tools whose results do contribute URLs. It contains between 1 and 128 entries, each with a different name.